Removing two credentials from a command's environment is narrower than isolating the command. Anthropic's Python orchestration mode example for the Claude API (`claude-opus-5-6`) does the former only. Before any shell command that the model requests, it unsets `ANTHROPIC_API_KEY` and `ANTHROPIC_AUTH_TOKEN` through `env -u`, and it prevents `~/.bashrc` from exporting them again by passing `--norc` to bash. The function responsible is `run_bash`, whose docstring states "No sandbox: example code only." It builds this argument list:

```python
without_keys = ["env", "-u", "ANTHROPIC_API_KEY", "-u", "ANTHROPIC_AUTH_TOKEN"]
[*without_keys, "bash", "--norc", "-c", command]
```